A conference-planning product splits a big job among specialists: one agent for venues, one for catering, one for the schedule, and a lead agent that passes tasks around. The design worked against Anthropic's hosted Managed Agents service. Now a client wants it on a self-hosted Claude Managed Agents server that the client's own administrators configure.

Handing work to other agents is called multiagent orchestration, and the hosted guidance for it carries over with one caveat. On a self-hosted Claude Managed Agents server, the server's settings can limit dynamic workflows or turn them off entirely. A design that leans on dynamic workflows therefore depends on how that particular server is configured. Before promising the feature, the developer asks the administrators whether dynamic workflows are enabled and which limits, if any, they have set.